The research agent `tools` array for the Claude API has two entries, one for web search and one for code execution. Web search uses the type `web_search_20260209` with the name `web_search`, and code execution uses the type `code_execution_20260521` with the name `code_execution`. The JSON below shows only the `tools` part of the request, not the full request.

```json
{
  "tools": [
    { "type": "web_search_20260209", "name": "web_search" },
    { "type": "code_execution_20260521", "name": "code_execution" }
  ]
}
```